**Once I adopt Linked billing, I can push all my Claude API costs onto customers, correct?**

Not all of them. Linked billing (beta) can't charge a customer in two situations, and to serve those requests you send them as requests that you pay for:

- The customer's organization can't be billed this way, as with organizations billed through a cloud marketplace (AWS, Google Cloud, or Azure).
- The endpoint can't bill a customer, as with Message Batches and Claude Managed Agents.

You pay for a request when its body has no `billing_policy` field or sets `bill_to` to `self` inside it. If Anthropic has limited your organization to billing customers, you can't pay for requests yourself.